An engineer inherits a service that calls `claude-opus-4-8` and wonders whether to leave it alone or upgrade it. Both paths are open, because Claude Opus 4.8 can still be used even though it now has legacy standing. Anthropic's recommendation leans toward the upgrade: developers should consider moving to the Opus model that is current. That model, and therefore the migration target to plan for, is Claude Opus 5.6.